**Checking a channel's effective instructions from a Python script**

Instructions for Claude in a Slack channel are joined from every level that sets them, so a script needs the inherited view to show what is in effect. Two Python statements do it, given a client that uses an Enterprise Admin API key from `ANTHROPIC_API_KEY`:

```python
import anthropic

client = anthropic.Anthropic()
channel = client.beta.organization.claude_tag.slack_channels.retrieve("slch_011CZkZmRt4vNq8sHbYw2KdX", include_inherited=True)
print(channel.settings.instructions)
```

The method is `slack_channels.retrieve`, part of the beta Claude Tag API, which only Claude Enterprise organizations can call.